**Three parts of an OAuth-backed Claude client in Rust, and what each is for**

Some companies put a gateway behind their own sign-in and send Claude API traffic through it. The Anthropic Rust SDK (beta) supports this by letting the application supply its own access tokens. The version below uses the `oauth2` crate and needs `cargo add anyhow oauth2`.

*Part one is the OAuth client.* It knows the client ID, the secret and the token address.

```rust
let token_url = TokenUrl::new("https://auth.example.com/oauth/token".into())?;
let oauth = BasicClient::new(ClientId::new("my-client-id".into()))
    .set_client_secret(ClientSecret::new("my-client-secret".into()))
    .set_token_uri(token_url);
```

*Part two is the HTTP client for token requests.* Redirects are switched off, which keeps the client secret from being forwarded to some other address.

```rust
let http = reqwest::Client::builder()
    .redirect(redirect::Policy::none())
    .build()?;
```

*Part three is the Claude client.* `base_url()` points it at the gateway, and `credentials()` receives an async function that fetches a token.

```rust
let client = ClientBuilder::from_env()
    .base_url("https://gateway.example.com")
    .credentials(async move || {
        let request = oauth.exchange_client_credentials();
        let token = request.request_async(&http).await?;
        let access_token = AccessToken::new(token.access_token().secret());
        anyhow::Ok(match token.expires_in() {
            Some(lifetime) => access_token.expires_in(lifetime),
            None => access_token,
        })
    })
    .build()?;
```

The function wraps the secret in `AccessToken`, imported as `anthropic::credentials::AccessToken`. A lifetime is attached with `.expires_in(lifetime)` only if the token response reported one; otherwise the token is returned as it is.

No caching code appears in the function, because the SDK client does that work. It keeps the token and fetches a new one ahead of expiry, or once a request has come back with a 401 response.